**Dispatcher does not start after a chart upgrade on GKE**

On GKE, upgrading the `cma-sandboxes` Helm chart while the settings file still holds old digests or an old `image.tag` can leave Claude Managed Agents sandboxes without a running dispatcher (the `cma-dispatcher` Deployment). Change those pinned values during that very `helm upgrade` and the newer image comes along with the newer chart. The exception is a release with `gke.sandboxAPIVersion` at `v1alpha1`, where the old image does not stop. The image affected is the 0.1.0 dispatcher, whose release works with the `v1alpha1` Agent Sandbox API alone.